**Two things to prove before tuning begins**

Does the component being tuned really take part in what the eval runs? And does the headline score come out the same when it is rebuilt from raw per-case results? Both questions need a demonstrated yes ahead of round one of any effort to raise a Claude-powered app's eval score. A no to the first means edits go into a disconnected mechanism, and a no to the second means the target is a mis-aggregated figure. Any progress would belong to an artifact, with nothing to ship. Skipping these proofs is called climbing on an untrustworthy eval.